**Your secret store is empty, yet the connection is active**

An empty slot where a customer's refresh token should be tells you nothing about how to relink them. In Linked billing, a beta feature of Claude Platform OAuth, an active connection that has a refresh token must be unlinked before the customer approves again, whether or not you can still find that token. To learn which kind of connection you're dealing with, check what the customer agreed to: a refresh token exists if their approval covered `offline_access`.